Claude Managed Agents carries beta status, and its beta header is `managed-agents-2026-04-01`. That status is the same wherever the feature is supported. The Claude API offers it in beta, and so do Amazon Bedrock, Claude Platform on AWS, and Claude Models on Google Cloud (Anthropic managed), for four platforms in total.